**Avoiding a frozen last segment**

A multi-segment video should end on a small movement payoff and not on a subject doing nothing. Two things are always paired for the last segment, known as the closer. One is an action-loaded reference image, where the subject is caught mid-gesture with a head turning or a hand reaching toward an object. The other is action lines built on motion verbs that describe concrete movement. A "final pose" reference, showing the subject already lying down or fully relaxed, is never reused there. These rules come from the narrative-arc reference of the QuickDesign skill in anthropics/claude-plugins-community.